**Timeline of one merchant agent turn**

This sequence follows a turn through `merchant_agent_runtime`, the package in Anthropic's `commerce-agents` repository that runs the merchant agent's loop on the Messages API.

**Once, before the turns.** `MerchantAgent` builds its static prompt and tool array.

**Per session.** The host application keeps a `MerchantSessionState`, which holds provenance and approval marks, and describes the session with a `MerchantSessionContext`. The context's `operator` is stamped on every change the session stages.

```python
state = MerchantSessionState()
session = MerchantSessionContext(session_id=sid, merchant_id=mid, operator=who)
async for event in agent.stream_turn(messages, session, state):
    send(to_sse(event))
await agent.update_memory(messages, session)
```

**Turn start.** The agent prefetches the merchant context and the memory facts.

**Each model call.** The request carries a cache breakpoint on the newest persisted message, a behavior named `rolling_conversation_cache`. The breakpoint is placed on the outgoing request only. Thinking is sent in `thinking_mode` at `thinking_effort` on every call, and this includes the calls of the analysis delegate.

**During streaming.** Tool calls execute concurrently through `merchant_agent.executor`, and events flow to the portal through `to_sse` from `commerce_common.streaming`. A component appears in `ui_partial` events while its call streams, whereas `ui` events hold validated, enriched payloads. Each time a change moves, `change_update` delivers its whole record, and a successful `stage_*` call sends the preview card as well. While `run_analysis` is running, `progress` events relay the analysis delegate's status lines. The file `commerce_common/streaming.py` lists all the event types.

**After the reply.** The host awaits `update_memory`, and the extraction runs on `memory_model`.